# How to set up the Eval-Driven Agent Development workshop

Eval-Driven Agent Development is a hands-on workshop in Anthropic's cwc-workshops GitHub repository, which collects materials from Anthropic-run Code with Claude workshops. Participants build an eval for a Claude Managed Agent that generates slide decks, then iterate the agent against that eval and see what it reveals. The materials are not maintained and do not accept contributions.

**Step 1: Gather the prerequisites.** You need four things before cloning:

- Node.js version 22 or higher, from nodejs.org or `brew install node`
- The `ant` CLI, version 1.6.0 or higher
- Any recent Docker, either Docker Desktop or OrbStack
- An Anthropic API key from platform.claude.com/settings/keys

On macOS, the workshop README installs `ant` with `brew install anthropics/tap/ant`. For Linux and Windows it points to the docs.

**Step 2: Clone, authenticate and build the render image.**

```bash
git clone <REPO_URL>
cd eval-driven-agent-development
npm install

export ANTHROPIC_API_KEY=sk-ant-...

docker build -t cwc-pptx-render .
```

The last command builds an image named `cwc-pptx-render` that holds LibreOffice in a container. The grader uses it.

**Step 3: Check the install.**

```bash
node --version    # should be v22.x or higher
ant --version
docker ps         # should not error
```

The Node.js output should read v22.x or higher, the `ant` version should meet the 1.6.0 minimum, and `docker ps` should run without an error.